No paid search or enrichment run starts until the user has seen the quantity and the maximum credits and has confirmed them. Getting a quote is free, and so is previewing within the free allowance. This is how the Enrichley plugin for Claude handles spending on B2B lead searches, which are requested in plain language, with finished prospect lists downloaded from Enrichley itself.